The commerce-evals skill, from the commerce-builder Claude Code plugin in anthropics/commerce-agents, tells eval authors to diff failure sets between runs. A failure set is the collection of cases that failed in a run of a shopping or merchant agent's suite. The skill gives its reason in these words: "a topline moving a point between live runs is noise."